Marisol coaches strength athletes and spends much of her working day in Claude. She wonders whether she could handle her coaching business from there as well, since her practice already runs on Fysigo.

The Claude marketplace lists a plugin called Fysigo for this purpose. Its listing describes it as a way to "Run your Fysigo coaching practice from Claude," and the work goes through the Fysigo MCP connector, the link between Claude and Fysigo. One condition comes first in the description: "18+ only." The plugin is meant for users aged 18 and over, which Marisol is. To get it, she opens the plugin's page at claude.com/marketplace/plugins/fysigo and chooses "Add to Claude," which opens in a new tab.